An internal HR assistant has the address of the company handbook written into its system prompt, yet it never manages to open the page. The assistant runs on Claude Managed Agents (beta), where the `web_fetch` tool opens only URLs that appeared in the session through certain sources, and the system prompt is not one of them.

Several other places fail in the same way. `web_fetch` cannot open a URL that appears only in the agent's configuration (including `allowed_domains`, the tool's list of permitted sites), in Claude's own output, in output from `bash` or the other sandbox tools, in an MCP tool result, or in a file attached to a user message.

The fix is to send the handbook URL in the text of a user message. Listing the handbook's domain in `allowed_domains` permits the site, but it does not make the URL count as having appeared.